A team wants Claude turned off in its Slack channel but wants the channel's instructions and model left intact. One update does it, sent to the channel's `slch_` ID through the Claude Tag API (beta, Claude Enterprise organizations only) with the Python SDK:

```python
client = anthropic.Anthropic()

updated = client.beta.organization.claude_tag.slack_channels.update(
    "slch_011CZkZmRt4vNq8sHbYw2KdX",
    settings={"enabled": False},
)

print(updated.settings.enabled)
```

Omitted settings aren't touched, and the printed line shows the stored value. The setting responsible is `enabled`, written `Enabled` in C# and Go.